`IfNotPresent`, set as `image.pullPolicy` in `cma-values.yaml`, lets self-hosted Claude Managed Agents sandboxes on Kubernetes use images that are already on the nodes. Without it, the default behavior is that sandboxes can't start while your image registry is down. The policy comes with one rule: never reuse a tag, because nodes would keep running the old image.

```yaml
image:
  registry: us-docker.pkg.dev/my-project/cma
  pullPolicy: IfNotPresent
```